# Questions about tokens and cost in a long Claude Agent SDK session

These answers apply to both the Python and the TypeScript Claude Agent SDK.

**Why does a long session hold so much more context than a short one?**
The context window, meaning everything Claude has available during the session, carries over from turn to turn without resetting. Tool inputs and outputs join the conversation history, the tool definitions and the system prompt. One large file read or one verbose command can add thousands of tokens in a single turn, and many tool calls add up.

**Does the unchanging part of each request need special handling?**
No. Content that is identical across turns, which covers the system prompt, tool definitions and CLAUDE.md, is prompt-cached automatically. That lowers both cost and latency for the repeated prefix.

**Which option reduces the tokens spent per turn?**
The `effort` option. It determines how much reasoning Claude applies, exchanging latency and token cost for depth within each response. A lower level uses fewer tokens per turn and costs less. In TypeScript, the top-level `query()` options could include:

```typescript
const options = { effort: "low" };
```

**Does `effort` work with any model?**
Only some models support the effort parameter, so support should be checked for the model that runs the session.

**How does an application get, or not get, the text of Claude's thinking?**
Extended thinking adds `thinking` blocks to the output. Whether their text is delivered to the application is controlled by the `display` field on `ThinkingConfig`, which exists in Python and in TypeScript.